To start a new Claude Agent SDK application with step-by-step guidance, a developer can use an interactive command that works whether or not a project name has been chosen yet. Both of these forms are valid:

```bash
/new-sdk-app my-project-name
/new-sdk-app
```

The first supplies the name up front and the second leaves it out. This command, `/new-sdk-app`, belongs to the Agent SDK Development Plugin in Anthropic's `claude-plugins-official` repository.